Nadia, an Owner of her firm's Claude organization, is ready to let Claude handle pull request follow-up, but finance wants a monthly ceiling on it. She assumes that some default ceiling applies as soon as the feature is enabled.

PR Steward has no spend limit of its own until someone sets one. Nadia first turns it on for the organization: on the Claude Ship page in Organization settings, she clicks the **Steward** switch, then **Turn on**.

Next comes the monthly limit. She goes to **Organization settings > Usage** (claude.ai/admin-settings/usage) and, under **Services**, sets the limit in the **PR Steward** row. Someone with only the Claude Ship Admin permission has to ask an Owner to complete this step before continuing, which means before turning PR Steward on for a repository.